Workflows that chain many tools pay a cost under traditional tool use on the Claude API: each individual call returns to the model before the next can happen. Latency and token use both grow as a result. Claude can avoid those repeated trips by writing a program that invokes the developer's tools itself from inside a code execution container. This approach is named programmatic tool calling, and it needs tool version `code_execution_20260120` or a later version of the code execution tool.